Notation in a grade 9–12 math lesson is formalized in the Synthesize phase rather than the opening Launch phase, and the approach is mathematical modeling. Lessons for grades 6–8 rely on ratio tables, double number lines and coordinate graphs within a problem-based design. Array/area models appear during Discuss for grades 3–5, where teaching is problem-based with gradual release. These grade-band choices apply only when the conversation gives no sign of the Illustrative Mathematics curriculum, and they come from Anthropic's `k12-lesson-plan-creation` skill, in its file `references/math.md`.